A teammate contributed a new endpoint to a board-game rules assistant, and it fails instantly. Nothing reaches Claude. The SDK complains that `fallbacks` isn't supported with the middleware.

The shared client already has client-side fallback installed. That beta SDK middleware retries a refused request on fallback models that the developer lists. The teammate's request also carries the `fallbacks` parameter, which does the same job. Because the two overlap, the SDK raises its error before sending the request, which explains why the failure is immediate.

Either of two changes resolves it. If the endpoint can rely on the middleware's list, the teammate removes `fallbacks` from the request and keeps the shared client. If the endpoint should keep `fallbacks`, the teammate sends that request from a client with no middleware. A single request cannot use both mechanisms.